A fitness tracker converts typed workout notes into records with an exercise name, a duration and an intensity of `light`, `moderate` or `hard`. Its developer used to force JSON by starting Claude's reply with a brace. Claude Sonnet 5.6, the new model, rejects that trailing `assistant` message (a prefill) with a 400 error.

Structured outputs on the Claude API are the replacement. Set through `output_config.format`, they make the response follow the schema that the request supplies. The developer drops the brace and ends `messages` with a `user` message holding the note.

For intensity, an `enum` in the schema restricts the value to the three fixed options. One exception applies: on Claude 5.5 and earlier models, that limit doesn't extend to capitalization. Code that also runs on Claude Sonnet 5.5, for instance, shouldn't depend on the exact letter case of the value.